**Quick Questions About the MCP Tool Annotations Interest Group**

**When was the group chartered?**
The initial charter of this Model Context Protocol (MCP) Interest Group is dated 2026-04-20.

**What does it study?**
It explores how tool annotations, hints such as `idempotentHint` and `openWorldHint`, help make agentic systems safe and usable across the MCP ecosystem.

**Where is the case for this work laid out?**
A post on the MCP blog titled "Tool Annotations as Risk Vocabulary" frames the motivation. Its address is https://blog.modelcontextprotocol.io/posts/2026-03-16-tool-annotations/.

**Has the group decided how annotations relate to security?**
No. How annotations should work together with trust, security and human-in-the-loop requirements appears among its open questions.

**Are runtime annotations and response annotations the same topic?**
They are listed separately. Runtime annotations are those that change between invocations. Tool response annotations have their own question. For each, the group asks whether it should be added to the protocol.

**Can the group add either one to MCP by itself?**
It cannot. An Interest Group of this kind produces problem statements and recommendations for Working Groups or SEP authors, and specification changes are made through the SEP process.

**Is the agenda fixed?**
The initial agenda is not exhaustive and will evolve as the group identifies new areas of interest.